The launch-your-agent skill, which builds agents on Claude Managed Agents from Claude Code, bases its evals on the founder's real past cases, which form the golden set. Case 1 serves as the build input and the rest are held back. The rubric is the per-run grader. If the founder has no past cases, today's verified output is saved as case 1 at close. Evals are re-run before a new agent version is promoted to the deployment.